**Q: How does the Claude for Manufacturing root cause skill confirm that timestamps from different systems line up?**

The `root-cause-capa` skill gives Claude four steps:

1. Convert every data source onto one zone-aware timeline, and name the zone in the output.
2. Apply the known per-source offset from the self-check, which is the clock skew that the `onboarding` skill measured.
3. Find at least one event visible in two sources and confirm that they now agree.
4. State the residual uncertainty.

For the third step, the usual anchor is a production stop that appears in both the MES (manufacturing execution system) export and the historian. The verification comes before any pattern check, and its result goes in the evidence appendix.